Users of Anthropic's IP Counsel plugin (ip-legal, in the claude-for-legal repository) may want to do setup for the first time, repeat the interview on a plugin they have already configured, or test their integrations again and nothing more. A single command covers all three. Repeating the interview takes the optional `--redo` flag, and re-probing integrations alone takes the optional `--check-integrations` flag. With no flag, the command is simply:

```
/ip-legal:cold-start-interview
```